Seven hours is the length of an autonomous refactoring session at Rakuten, which Anthropic offers as evidence of sustained technical work with no human intervention. The figure is an example and not a fixed duration, since Anthropic says the time varies with the complexity of the task and the requirements of the project. It supports a broader claim in Anthropic's claude.com article on agentic coding: tools like Claude Code can keep context over long stretches and build on what they did earlier.